Two paragraphs of a Claude reply are visible in a chat window when a safety classifier stops the response. Those paragraphs will not vanish by themselves, because the Claude API leaves earlier events untouched. The app's handler should wait for the stream to finish, look at the stop reason, and put a message in place of the unfinished reply when the value is `"refusal"`. That value identifies a streaming refusal, and it arrives only at the end of the stream.